Two volunteers at a nonprofit are each building a Zoom chat app. Sofia cannot find the permissions she needs on the **Scopes** page, and Raj cannot add his app to his account.

The Zoom plugin's team-chat setup guide (anthropics/knowledge-work-plugins) gives a cause for each problem.

Scopes not appearing points to the wrong app type. Sofia should verify that she created a General App (OAuth) and not a Server-to-Server OAuth (S2S) app. Server-to-Server OAuth apps do not support Team Chat or Chatbot features; only General App (OAuth) does.

An app that can't be added is missing required configuration. Raj needs to complete all the steps in **Basic Info** and **Features**.